A recruiter asks Claude to post a Teams chat message and gets a permission error that points toward administrator consent. Felix, who limited write actions to a few named people last month, is tempted to follow the hint.

He should not. When write actions on the remote Microsoft 365 connector for Claude Desktop on 3P are limited to specific users, the fix is to add the missing scope, such as `ChatMessage.Send`, to that user's own grant. The **Grant admin consent for {your organization}** button on the **M365 MCP Server for Claude** app's **Permissions** page in Microsoft Entra approves the write scopes for every user, and so does the admin consent link:

```text
https://login.microsoftonline.com/YOUR_TENANT_ID/adminconsent?client_id=07c030f6-5743-41b7-ba00-0a6e85f37c17
```

If Felix uses either one to approve a permission that Anthropic adds later, he revokes the write scopes for the tenant again afterward.